**Q: Marketing plugin, team messaging: which tool is included?**

Slack. The marketing plugin in Anthropic's GitHub repository anthropics/knowledge-work-plugins has a Chat category, and Slack is the MCP server it includes there. Microsoft Teams is listed as another option. Plugin files refer to the category with the placeholder `~~chat`, which stands for whatever chat tool the user connects. Because the plugin describes its workflows by category, a team that uses Microsoft Teams can connect an MCP server for it in place of Slack. The plugin's `CONNECTORS.md` states that any MCP server in the category works.